A server-side tool call and its result can land in different Claude API responses: one response contains the call, and a later one opens with the result. A conversation that holds the result without the call is rejected with a 400. Consider a loop that replaces the previous paused assistant message each time it resumes, instead of adding a new one; it can discard exactly the call that is needed. The rule is to append and keep every response whose `stop_reason` was `"pause_turn"`, the value returned when the server's sampling loop reaches its iteration limit.